**A labeling tool that expects values from 0 to 1000**

When a downstream tool wants every x and y between 0 and 1000, do the division yourself. For an 800x600 image that the Claude API processes unresized, a point at (200, 450) converts to (250, 750) by dividing by the width or height and multiplying by 1000. Asking for those scaled numbers in the prompt works poorly with Claude, whether the model is Claude 4.7 or later or another Claude model. What the prompt should ask for is absolute pixel coordinates.